`Anthropic\Core\Exceptions\RetryableException`, thrown from a middleware in the Anthropic PHP SDK, causes the SDK to retry the attempt. Once no retries are left, the SDK throws that exception unchanged. It is one of two special cases for exceptions raised by middleware, the code that runs around each HTTP request. The other is a PSR-18 `ClientExceptionInterface`, which the SDK treats as a connection error and surfaces as `APIConnectionException`. Any other exception reaches your code exactly as the middleware threw it.